**What should a clean namespace look like after removing a Helm install of a Claude Enterprise MCP tunnel?**

With the install's Secrets deleted, check it this way:

```bash
kubectl -n mcp-tunnel get pods,secrets
```

Nothing from that install should be listed. The one allowed exception is renewal pods that stay on Argo CD. If you see a failed setup Job or its pods, delete the Job together with its objects:

```bash
kubectl delete job,sa,role,rolebinding,netpol -n mcp-tunnel \
  --field-selector metadata.name=mcp-tunnel-setup
```

On Argo CD an object can still remain. In that case, remove its `argocd.argoproj.io/hook-finalizer` finalizer, with `kubectl edit` for example. An install with another install name uses that name wherever `mcp-tunnel` appears.